Receiving an invitation from an admin is not enough to start using Claude Code through an organization's Claude Console. The invited person still has four things to do: accept the invite, check the system requirements, install Claude Code, and log in. The credentials for that login are the person's Claude Console account credentials.